How fresh are the biomedical results Claude reports, and where do they originate? New research enters PubMed every day, and Claude queries the latest available NCBI data in real time. Three official NCBI sources supply it: PubMed/MEDLINE, the PubMed Central full-text archive, and the E-utilities API, which is NCBI's official programmatic access. Even so, results might not match the most current or accurate data that the National Library of Medicine has. These are the data terms of Claude's PubMed connector.